`sandbox.network` is the Claude Code settings object that controls which hosts, ports, and sockets sandboxed commands can reach. The sandbox sends outbound traffic through a proxy, and that proxy applies the lists the object holds, such as `allowedDomains` and `deniedDomains`. It is unset by default. In that state no domains are pre-allowed, and the session's permission mode decides what happens to each new host.